`IndexError: list index out of range` crashes a museum's preview generator on `message["content"][0]`. The Python script builds one-line previews of staff Cowork sessions, and the quick patch on the table is to skip the offending messages.

These records come from the Compliance API local session messages endpoint (Claude Enterprise only) with `provenance.type` equal to `content_unavailable`. Their `content` array is empty, and `provenance.reason` says why: `not_captured`, `client_aborted`, `retention_elapsed`, `oversize` (a single message above the per-message size bound) or `cmek_key_revoked`, which is reserved and not currently returned.

Keep such a message in place as present but unavailable, and accept `provenance` types and reasons that the code doesn't recognize.

```python
prov = message["provenance"]
if prov and prov["type"] == "content_unavailable":
    preview = f"(unavailable: {prov.get('reason')})"
```